Under 300 words is the target length for a status update addressed to executives, and its content should be about outcomes and goals rather than activities and tasks. An update for engineers may run longer, provided it remains easy to skim. For any audience, key points go in bold and lists go in bullets so the text can be scanned. Claude receives these formatting instructions from the stakeholder-update skill in Anthropic's product-management plugin.